# Code review: an issuer entry that grants too much

This change adds a single sign-on issuer to the settings file of a self-hosted Claude Managed Agents server. An issuer entry tells the server which OpenID Connect tokens to accept and how to turn their claims into a caller and a role.

```yaml
auth:
  issuers:
    - name: staff
      issuer_url: https://idp.example.com
      audiences:
        - intranet-portal-client-id
      subject_claim: email
      stable_subject: true
      groups_claim: /access/groups
      roles:
        - group: "agents-admin"
          role: admin
        - group: "eng-*"
          role: developer
      default_role: user
```

**`audiences`: needs an answer.** This is the portal's client ID, so tokens that the portal already holds will work here. Does the portal send them to any other service? The server accepts such a token from whoever holds it, so keep this value only if the tokens go nowhere else.

**`default_role`: please remove.** It applies to callers whose groups match none of the `roles` pairs. The change description limits access to engineers, and a default suits only the case where everyone who can get a token for this audience should get in. `roles` alone is valid.

**`roles`: fine.** `agents-admin` matches exactly. In `eng-*`, the `*` covers any run of characters, while `?` would cover one. The allowed roles are `admin`, `developer` and `user`, and a caller who matches several pairs gets the highest role.

**`groups_claim`: fine.** The default is `groups`. The leading `/` makes this a JSON Pointer into nested claims.

**`subject_claim` and `stable_subject`: needs evidence.** The caller is identified by `sub` by default. Because `email` is neither `sub` nor `oid`, `stable_subject` applies. Writing `true` asserts that the provider never changes a person's value and never reassigns it, and the server doesn't verify that. If we can't confirm it, use the default `false` and accept that agent tokens omit `actor_sub` and `actor_iss`.